**The shader TypeScript subset in Claude Code mods**

A Claude Code mod's shader file, the GPU code that a `Shader` element runs for a backdrop in the Desktop app's Code tab, is written in a subset of TypeScript. The subset excludes `while` loops, recursion and imports from other files. For the complete rules and the list of callable functions, get the type definitions with the Claude Code CLI and search them for `claude-code/shader`. The `Shader` element is available from Claude Code v2.1.326 in the Code tab.